While cleaning up configuration files, a systems administrator at a university lab finds this line on staff workstations and on the lab's self-hosted runners:

```
CLAUDE_CODE_AUTO_MODE_SERVER=0
```

He knows it turns off the server-side safety checks for Claude Code's auto mode, and he wonders whether it will still have an effect after the upcoming change.

According to Anthropic's December 18, 2026 notice, auto mode will require server-side checks from February 16, 2027. From that date, settings that turn those checks off, including this one, will no longer apply in Claude Code 2.1.345 or later.

Self-hosted runners are the exception to leaving the line alone. There, such settings still need to be removed, so that actions aren't blocked. He should delete it from every runner before the deadline.